For Managed Agents, three points govern `search_result` blocks, the Claude content blocks that hold a developer's text with a source and title. First, they are accepted only in tool results, unlike in the Messages API, which also allows them in a user message. Second, each block should have `citations.enabled` set to `true`:

```json
"citations": {"enabled": true}
```

Third, `agent.message` events don't include citations, even with that setting in place.